Raw picture data from a remote participant is arriving in Mei's Linux app, frame after frame, and she needs a way to draw it on screen. She builds tutoring software and has not yet settled on an interface toolkit.

The drawing tools depend on that choice. The Qt vs GTK comparison in the Zoom plugin's SDK wrappers guide, in Anthropic's knowledge-work-plugins repository, says Qt apps render Zoom video with QPainter / QImage, while GTK apps render it with SDL2 / Cairo.

The guide's samples show the two routes. In the Qt code, a Zoom Video SDK frame in YUV format is converted into a `QImage`:

```cpp
QImage frame = convertYUV420ToRGB(data->getBuffer(), 
                                   data->getWidth(), 
                                   data->getHeight());
```

The GTK sample instead passes the YUV data straight to an SDL2 texture with `SDL_UpdateYUVTexture`, and a comment in that code notes that SDL handles the conversion.